After the `EnableLogging` policy has been turned on, an admin troubleshooting Claude for M365 on Windows needs to know where the recorded add-in events can be found. The folder to open is the following:

```text
%LOCALAPPDATA%\Microsoft\Office\16.0\Telemetry
```

That path holds the Office Telemetry Log, a record that can show CPU and runtime error events for add-ins when Office crashes or stops responding.